**Q: I'm building with the Zoom Video SDK on a Linux box and my raw audio callbacks never fire. Is there some system dependency I'm missing?**

Very possibly. The PulseAudio setup guide in the Zoom plugin's video-sdk skill (found under `partner-built/zoom-plugin` in the anthropics/knowledge-work-plugins GitHub repository) states that the Zoom Video SDK for Linux requires PulseAudio for raw audio functions. PulseAudio is the audio service the SDK depends on for this feature, and the guide is explicit about the consequence of leaving it out: audio raw data callbacks will not work. Check first whether PulseAudio is installed and running on that machine before you dig into your callback code.